**Recovering a set-aside prompt after a session's process restarts**

A background session's process can stop because the session sat idle long enough or because it was stopped outright. On Claude Code versions before v2.1.257, either event erased a prompt the user had stashed inside that session, since only the live process held it. Release v2.1.257 stored the stashed text with the session itself, so it survived a stop and a later start. In a session opened from agent view (`claude agents`, research preview), the key that both stashes and restores the prompt is `Ctrl+S`.